**Decision guide: picking an AWS route for async tools**

Async tools are a Messages API feature in which an application marks a slow tool call as still running and delivers the outcome later. Three AWS routes offer them, each on a different set of models, so the model you want often decides the route.

| Model | Amazon Bedrock | Amazon Bedrock (bedrock-runtime) | Claude Platform on AWS |
| --- | --- | --- | --- |
| Claude Fable 5.2 | No | Yes | Yes |
| Claude Mythos 5.2 | No | Yes | No |
| Claude Fable 5.1 | Yes | Yes | Yes |
| Claude Mythos 5.1 | Yes | Yes | No |
| Claude Fable 5 | Yes | Yes | Yes |
| Claude Mythos 5 | Yes | No | No |
| Claude Opus 5.6 | No | Yes | Yes |
| Claude Opus 5.5 | Yes | Yes | Yes |
| Claude Opus 5 | Yes | Yes | Yes |
| Claude Opus 4.8 | Yes | Yes | Yes |
| Claude Sonnet 5.6 | No | Yes | Yes |
| Claude Sonnet 5.5 | Yes | Yes | Yes |
| Claude Sonnet 5 | Yes | Yes | Yes |
| Claude Haiku 5.5 | Yes | Yes | Yes |

**If you need a Mythos model,** rule out Claude Platform on AWS, whose async tools list has none. Claude Mythos 5.2 points to bedrock-runtime, Claude Mythos 5 points to Amazon Bedrock, and Claude Mythos 5.1 works on both.

**If you need Claude Fable 5.2, Claude Opus 5.6, or Claude Sonnet 5.6,** choose bedrock-runtime or Claude Platform on AWS.

**If you choose bedrock-runtime,** two conditions apply. Requests must go through InvokeModel, because Converse doesn't support async tools. The feature is also unavailable on bedrock-runtime in AWS GovCloud.